Not every document in a data room is necessarily read during diligence with the Corporate Counsel Plugin from Anthropic's claude-for-legal repository. Where the materiality threshold says to take the top N by value, the review follows that limit rather than covering the whole set. The skill that applies thresholds this way is diligence-issue-extraction, which turns virtual data room (VDR) documents into issues in house format, organized by category.